The `version` check on a Claude Managed Agents agent update is the recommended default, and it suits interactive callers in particular. The caller includes the agent's current version, which must be 1 or higher, in `POST /v1/agents/{id}`. If that number no longer matches the agent's current version, the API returns a 409, even when every field sent already equals the stored value. The caller then re-reads the agent with `GET /v1/agents/{id}`, takes `.version` from the response and retries.